**`client_tool_results` in `web_fetch.url_sources`**

`client_tool_results` is a read-only attribute in the `anthropic_beta_agent` data source of the Anthropic Terraform provider (public beta), nested in the `url_sources` object of the `web_fetch` tool config. It says which custom tools' results contribute URLs that may be fetched by the Claude Managed Agents agent being read. The attribute is null when not set, and that null allows every custom tool's results.

```
tools.agent_toolset_20260401.configs.web_fetch.url_sources.client_tool_results
```